**Per-field repair of managed blocks**

`permissions`, `autoMode`, `worktree` and `attribution` are the four managed settings blocks that Claude Code v2.1.282 or later repairs field by field instead of dropping whole. An invalid lock inside one of them, such as `permissions.disableBypassPermissionsMode`, reads as its restrictive value. An invalid `permissions.defaultMode` reads as `default`. For reference, a valid lock looks like this in `managed-settings.json`:

```json
{
  "permissions": {
    "disableBypassPermissionsMode": "disable"
  }
}
```